**Q: My Zoom integration already has `report:read:admin` for meeting data. I assumed webinar reporting would need its own separate classic scope. Is that right?**

No, the webinar reports are listed under the same scope. In Zoom's classic OAuth scopes, as listed in the reference bundled with the Zoom plugin's `oauth` skill (anthropics/knowledge-work-plugins), `report:read:admin` is associated with five webinar report APIs: Get webinar detail reports, Get webinar participant reports, Get webinar poll reports, Get webinar Q&A report and Get webinar survey report. They appear alongside the meeting equivalents, and Get history meeting and webinar list spans both kinds of event. The scope's description is simply "View report data", with no split between meetings and webinars.